Ravi, a freelance translator, likes to switch off every optional setting on the sites that he uses. On claude.ai he goes looking for a way to turn down absolutely everything the site stores in his browser.

Some of it cannot be turned down. Anthropic's websites use a category called Necessary cookies, which provide the basic functionality of Anthropic's Services and cannot be refused. They cover jobs such as authentication, site preferences and security. The cookie opt-out preference itself counts as one of those site preferences, so it belongs to the Necessary category too.

Ravi still has choices. Anthropic's Analytics and Marketing cookies are not necessary to deliver the Services, and he can control how and when his personal data is shared or used through "Settings > Help > Your privacy choices" in the overflow menu of claude.ai.